**Q: My manager asked me to justify automating this. When is the API for Claude Tag Bundle plugins actually the right tool?**

Three situations fit it well:

- You want the plugins that Claude should load in Slack recorded in a version-controlled list.
- You want a pipeline to deliver a plugin to a team.
- You need a plugin to stop loading in Slack.

A Claude Tag Bundle gives Claude tools in the Slack channels and workspaces that it's attached to, and its plugins add skills, hooks, and MCP servers to Claude's sessions. The Claude Tag API is in beta and is limited to Claude Enterprise organizations. If the goal is to upload a plugin or edit its contents, use the Plugins API instead.